The optional `rbac_group_ids` parameter attaches groups to a Claude Enterprise invite created with the Admin API's `POST /v1/organizations/invites`. Each entry is a group ID with the prefix `rbac_group_`, such as `rbac_group_01UvWxYzAbCdEfGhIjKlMn`. Assignment happens when the invited person accepts. Since joining a group can grant the permissions attached to that group's roles, a non-empty list requires the Enterprise Admin API key to carry `write:rbac_groups` on top of `write:members`.